A translation-workflow agent rebuilds each assistant turn by hand, copying only the `tool_use` block, on the theory that status notes already shown to the editor have done their job. With progress updates (the short notes between tool calls, displayed through the beta setting `thinking.display: "updates"` and the `thinking-display-updates-2026-08-18` beta on the Messages API), that drops needed content. When returning a `tool_result`, send Claude's previous response back whole in the assistant message, thinking blocks included. The visible text of an update is a summary, and the block gives Claude its full note on the next request. In Python, with a supported model such as `claude-opus-5-5`:

```python
messages.append({"role": "assistant", "content": response.content})
messages.append(
    {
        "role": "user",
        "content": [
            {
                "type": "tool_result",
                "tool_use_id": tool_use_id,
                "content": "Glossary has 42 terms.",
            }
        ],
    }
)
```